**What exactly gets destroyed when I remove self-hosted Claude Managed Agents from our Kubernetes cluster, and what's left over?**

The uninstall deletes two namespaces, `cma` and `cma-server`, along with all their contents. That covers Secrets, the `/workspace` volumes that belong to sessions, and any database you placed inside either namespace. Age doesn't protect a session: all of them lose their files, so copy out anything you need before the first command.

Two things can outlast the uninstall. A database that lives outside those namespaces isn't touched. And if your storage class has the reclaim policy `Retain`, the disks that backed the deleted volumes remain until you delete them yourself.